A biostatistician keeps a few reusable instruction packages saved on her own laptop. They load fine when she runs Claude Code in the terminal, yet Cowork in Claude Desktop ignores them. Her employer's Claude Enterprise organization has applied the HIPAA configuration, the setting that brings Claude Code (local mode) and Cowork (local mode) under its Business Associate Agreement (BAA) with Anthropic.

These are skills and plugins stored on the member's computer, and the two products treat them differently. In the Claude Code terminal and the Code tab of Claude Desktop they are available unless managed settings turn them off. In Cowork they are off until an Owner turns on **Skills**, found in the "Policy" tab of **Organization settings > Plugins & skills**. In either product the BAA doesn't cover them, so she must keep protected health information out of them.